A founder building software for lawyers is deciding whether his team should write its own system for linking AI answers to primary sources. He would like to hear from someone who has already tried.

Jake Heller, Head of Product for CoCounsel at Thomson Reuters, spoke to this in Anthropic's June 23, 2025 announcement of Citations, the API feature that grounds Claude's answers in source documents. CoCounsel is Thomson Reuters' AI platform for legal and tax professionals. "We first built this ourselves, but it was really hard to build and maintain," Heller said. He added that Citations "makes citing and linking to primary sources much easier to build, maintain, and deploy to our users." In his account, the capability helps minimize hallucination risk and also strengthens trust in AI-generated content.